**I took a contractor off the test list for our Sign in with Claude app. That kills the tokens we have for them right away, correct?**

Don't count on it. When you remove an email address from the **Test users** list of a Sign in with Claude OAuth app (beta), tokens that your app already holds for that person might go on working until they expire. The list, found on the app's **Settings** tab in the Claude Console, decides who can sign in while the app is in testing. Once off it, the contractor would see the message that the app is in testing on a new attempt, but removal doesn't guarantee that earlier tokens stop at that moment.